Can a Model Context Protocol client retrieve several URIs with a single request, and is the protocol able to support a `seek` operation of the kind filesystems offer? These are open subjects that a chartered MCP group intends to examine while deciding which ways of reading from a filesystem suit MCP Resources, the primitive that addresses content by URI. The Filesystems Working Group lists them in its charter under read semantics.